**Two ways to run related-skills-surfacer**

The related-skills-surfacer skill in the legal-builder-hub plugin (Anthropic's claude-for-legal repository) suggests related community skills after a task, and it can be started in two ways. A user can invoke it directly, for example by asking "what else is out there for X?". It can also be wired into other plugins through a Stop hook, in which case each sibling plugin must declare a Stop hook that calls this skill. That wiring is not present by default, so without it the skill has to be invoked directly.